"NOL cannot be created from thin air or assumed" is the rule governing a net operating loss (NOL) balance for a new business or a first modeled period, which starts at 0. The balance grows only when pre-tax income (EBT) is below zero, in which case `ABS(EBT)` is added as NOL generated; otherwise nothing is added. NOL utilized is then subtracted to reach the ending balance. This is the NOL carryforward schedule in `formulas.md`, used by the 3-statement-model skill of the model-builder plugin in Anthropic's anthropics/financial-services repository.